A theatre's stage-management assistant needs cue sheets from a tool server in the building's back office. The developer's plan connects Claude to that server with MCP tunnels, and the project tracker reads "try it and see" for Claude Models on Google Cloud (Anthropic managed), where the assistant runs.

The trial can be skipped, because MCP tunnels are not supported on this platform. Features there carry different statuses, and they call for different actions. Beta features, such as self-hosted sandboxes, are available. Unconfirmed features, such as Managed Agents webhooks, haven't been verified either way and deserve a test. MCP tunnels are in neither group: the status is a plain no.

The platform generally follows the first-party Claude API's feature availability, but this is one of its listed exceptions. The theatre needs a different approach for reaching its cue sheets.